# Worked example: formatting a document with an MCP prompt in the CLI

The Building with the Claude API course includes an example command-line client, written in Python, for the Model Context Protocol (MCP). This walkthrough uses it to run a prompt, which in MCP is a set of user and assistant messages defined by a server. The goal is to rewrite `plan.md` in Markdown format.

**Start the client.**

```
uv run main.py
```

**Find the prompt.** Typing a forward slash shows the available prompts as commands. The client retrieves all prompts available from the server with this method, which calls the session's `list_prompts` and returns the `prompts` array:

```python
async def list_prompts(self) -> list[types.Prompt]:
    result = await self.session().list_prompts()
    return result.prompts
```

**Select it and supply the argument.** The user picks "format", the prompt that rewrites a document's contents in Markdown format. The system then asks for the required argument, which here is the document to format. Selecting a prompt may bring up a choice among available options such as document IDs. The completed command reads:

```
/format plan.md
```

**See where the value goes.** On the server, a prompt function can accept parameters. A document formatting prompt might be declared as follows, and the `doc_id` that it receives is interpolated into the prompt:

```python
def format_document(doc_id: str):
    # The doc_id gets interpolated into the prompt
```

**Let Claude finish.** The complete prompt is sent to Claude with the interpolated value in place. From there, Claude can use tools to fetch additional data and complete the formatting task.